Tier is one of the labels in the Regulatory Source Catalog, the reference list behind the reg-feed-watcher skill of Anthropic's regulatory-legal plugin. It has two values. *Primary* means the feed comes from the regulator itself. *Secondary* means it comes from a commentator, an aggregator or a law firm that summarizes primary sources. The catalog attaches a rule to the second tier: "Always trace a secondary source back to the primary before treating it as authoritative."